**`workspace_ids` on `anthropic_federation_rule`**

`workspace_ids` is a read-only list of strings on the `anthropic_federation_rule` data source in the Anthropic Terraform provider. It holds the tagged IDs of the workspaces that the federation rule (an authorization rule binding an external OIDC identity to Anthropic) is enabled for. The list may be empty for older rules that only carry the legacy `workspace_id` binding.

```hcl
data.anthropic_federation_rule.example.workspace_ids
```